**Q: Any cost gotchas with dynamic workflows in Claude Managed Agents?**

Yes: every agent in a workflow run uses tokens. A run executes a program, written by your agent, that runs many agents in phases, so the usage comes from all of them. Set a session budget whenever dynamic workflows are on. The budget's amount is in cents, so "500" means $5.

In Managed Agents (beta), workflows default to enabled on the `multiagent_20261001` type, so the budget advice applies even if you never wrote a `workflows` member. To switch them off, write `workflows: {"type": "disabled"}`. It also helps to have the `system` prompt reserve runs for tasks that need them and never say "always use a workflow run."